**A few people on my team are way ahead of everyone else with Claude Cowork. My instinct is to let them experiment and then roll out what they make to the rest of us. Does that match what Anthropic recommends?**

It does. Anthropic's guide "Deploying Claude across your organization" uses the word "champions" for the people who build first, and its advice has two parts in sequence: "Give champions room to build, and then provision their work so everyone after them has a leg up." Room to build comes first. Provisioning follows, which means making what the champions created available to other employees. The stated purpose is that the people who adopt Claude Cowork later begin with an advantage from work that has already been done.